Hannah maintains the release workflows for a mapping startup on GitHub Actions. She is rewriting the conditions that decide which jobs may receive Anthropic tokens, and her first draft says nothing about whose repositories the jobs come from.

Those conditions are the `match` object of a Claude API federation rule, which binds an external OIDC identity to Anthropic. Rules on well-known shared issuers (GitHub Actions, GitLab, Buildkite, Terraform Cloud and Google) must constrain tenant identity. Hannah can satisfy this in one of three ways:

- an identity-bearing claim;
- a tenant-pinning subject prefix, such as `repo:YOUR_ORG/...`;
- a CEL condition that references one of those identity claims, for example `claims.repository_owner`.

She sends the conforming `match` to `POST /v1/organizations/federation_rules/{federation_rule_id}` with an `org:admin` OAuth token. Because `match` is replaced as a whole object, the request includes every matcher she wants to keep.